**I'm building a dashboard tile that reads "X of Y passed", like the summary line on the Security posture page. Which fields of the Compliance API response hold X and Y?**

None do. `GET /v1/compliance/organizations/{organization_id}/security_posture` carries no score and no counts, overall or by group, so derive both from `controls`. X is the number of entries rated `passed`. Y covers entries rated `passed`, `failed` or `not_attested`, minus any whose `status` is `attestation_not_enabled`. Entries rated `descriptive` go in neither. In Python, with the parsed JSON in `body`:

```python
controls = body["controls"]
x = sum(c["rating"] == "passed" for c in controls)
y = sum(
    c["rating"] in ("passed", "failed", "not_attested")
    and c["status"] != "attestation_not_enabled"
    for c in controls
)
```

The tile can still differ from the page, which counts some controls that the response omits.